Aki KB is a Chilean storage rental company that uses Vambe's Claude-powered conversational platform. Its response times dropped from two to three hours to seconds, according to the Claude Platform case study on Vambe. The Aki KB team said: "One of our biggest fears was losing our personal touch—we've always been known for that." The team added that finding the right mix between technology and human service was important, "and Vambe delivers that perfectly."